The marketing assistant at a driving school is planning a local offer. His manager wants to know how many leads in one city came from a particular source, and who they are. All of them are stored in GoHighLevel.

He can put the question to Claude through the `find-contacts` skill in the Contact Manager for GoHighLevel plugin, made by MakeBox AI. The skill searches GoHighLevel contacts by name, phone, email, tag, city, source, owner, date or the user's own fields. It also builds segments, groups of contacts that match chosen criteria, and gives a count with them. Because city and source are both among the searchable fields, the assistant can ask which contacts match them and bring his manager the segment along with its number.